**What do the employment and IP plugins in Claude for Legal cover?**

The `employment-legal` plugin adds hire and termination review with jurisdiction-specific flags, worker classification and internal investigations. It includes a leave tracker covering FMLA, CFRA, PFL and ADA, and it supports policy drafting with state supplements.

On the intellectual property side, `ip-legal` adds trademark clearance, FTO triage, and C&D drafting and triage. It also handles DMCA takedown and counter-notice, OSS compliance, IP clause review and portfolio tracking. Both plugins are in the anthropics/claude-for-legal repository, and their output is a draft for attorney review.